`GET /log_entries` returns PagerDuty log entries for the whole account. Its parameters, as given by the pagerduty-api skill in Anthropic's claude-tag-plugins repository, are `since`/`until`, `team_ids[]`, `include[]` and `is_overview`; setting `is_overview` to true keeps only the high-level trigger, escalate and resolve entries. The narrower `GET /incidents/{id}/log_entries` is scoped to one incident and gives its paging, acknowledgement and resolution timeline.

```
GET /log_entries?is_overview=true
```